**Request-body capture for preserved thinking (Claude API)**

A request-body capture is a record of the exact bodies an application sends to the Claude API during a few normal conversations. It is used to find the history edits that break preserved thinking, the check on models such as Claude Fable 5.1 and Claude Haiku 5.5 that ties each `thinking` block to the conversation that produced it. The capture holds every request, in send order, as the JSON went over the wire. Assistant turns are included with their `thinking` blocks and `signature` values exactly as the API returned them.